Skills, the written instructions that Claude follows much like an employee would, encode an investment firm's best practices, according to Anthropic's guide "The AI investment firm." The guide draws two consequences for staff. Junior employees don't have to start from zero, and senior employees spend more of their time on judgment calls and coaching than on checking junior work.